**What picks up a message thread that can no longer be continued**

A Claude API message thread stops accepting continuations, answering `404`, once its requests move between a `passthrough` user profile ID and a different ID or none. A `passthrough` ID names an end customer that buys API access from you, and this can happen to in-progress conversations when you start sending it. The conversation can still carry on, because it gets replayed in a new thread. The SDK thread helper performs that replay.